A tunnel's detail page in the Claude Console displays the domain of that MCP tunnel (MCP tunnels on Claude Platform are in research preview). It opens from the MCP tunnels page at `platform.claude.com/workspaces/default/resources/mcp-tunnels`. Use the workspace picker in the sidebar to select the workspace that holds the tunnel. The domain shown there is the one used when verifying a Helm deployment of the tunnel stack.